If you must be certain that every connection from a device exits through your corporate proxy, the control belongs at the firewall or secure web gateway: deny direct egress there and permit only the proxy. Any process on the device can still connect directly wherever the network lets it, and a broken or unreachable proxy auto-configuration (PAC) script on an open network can quietly lead to direct traffic. This is why the proxy configuration of Claude Desktop on 3P counts as routing rather than enforcement.